**Q: I'm a bit lost on discovery in MCP auth. There seem to be two kinds of metadata involved. What does each one do?**

Authorization server discovery in the Model Context Protocol (MCP) authorization specification, version 2026-07-28, has two parts. In the first, the MCP server advertises which authorization servers are associated with it, using OAuth 2.0 Protected Resource Metadata (RFC 9728). In the second, the MCP client works out the authorization server's endpoints and supported capabilities through authorization server metadata discovery, meaning OAuth 2.0 Authorization Server Metadata (RFC 8414) or OpenID Connect Discovery 1.0. One kind identifies the authorization server, and the other describes how to use it. Implementations MUST follow the specification's normative Authorization Server Discovery requirements.